The Config page in Claude for Government is where tenant administrators and organization owners set product behavior for the people they manage. It covers things like session limits, which products members get, and telemetry. To reach it, open the admin portal and go to **Settings > Config**. The page exists at both the tenant level and the organization level, and the list of settings it shows is the same at each.